Minutes that still contain stand-in text are not accurate until an attorney supplies the missing content. Such gaps arise, for instance, when no agenda or slides were shared and a discussion summary is left as `[PLACEHOLDER — summarize discussion here]`. So that the attorney can see where input is needed, Claude is told to flag any such part when it outputs the draft. That direction is in Step 5 of the board-minutes skill in Anthropic's corporate-legal plugin.